A training coordinator at a university press wants to learn when editors ask Claude for help in Cowork and how long their requests run, so she can plan a workshop. A survey got four replies.

Cowork's OpenTelemetry monitoring, available on Team and Enterprise plans, logs an event named `user_prompt` when a user submits a prompt. Besides the standard attributes, such as `session.id`, it carries `event.timestamp` (an ISO 8601 timestamp), `event.sequence` (a counter that orders events sharing a timestamp), `prompt_length` and `prompt`, the prompt content.

Timing and length come from `event.timestamp` and `prompt_length`. Whether the prompt text itself is included depends on the organization's content capture settings, which control what events carry beyond metadata. Sessions on an editor's computer need Claude desktop app 1.1.4173 or later.